`claude-lock.json` is the file that `ant apply`, a command of Anthropic's `ant` CLI, writes to track the Claude Managed Agents resources it manages, such as agents and environments. Under its `resources` object, each key is a resource file's path exactly as the `ant apply` plan prints it, and the entry's `id` field holds the resource's ID. A shell script can pull those IDs out with `jq`:

```sh
AGENT_ID=$(jq -r '.resources["./agents/summarizer.md"].id' claude-lock.json)
ENV_ID=$(jq -r '.resources["./environments/cloud.yaml"].id' claude-lock.json)
```